Halfway through preparing a quarterly review, a finance analyst needs to find several agreements stored in his company's Ironclad account. He knows roughly what he is looking for and would rather describe it in a sentence than hunt for each file, some of which may still be in a workflow.

Ironclad Contracts, a plugin in the Claude marketplace, fits this task. Behind it is Ironclad's MCP server, the component that gives Claude access to search Ironclad. Through that server, Claude can search both the contract repository and the workflows using plain language, so the analyst can type his question the way he would say it aloud. According to Ironclad, the right contracts and answers come back instantly. The plugin's tool list includes one named `conversational_search`.